**M3 date format for Claude for Manufacturing? Is it always YYYYMMDD?**

It is not always that. The ERP connector file of the Claude for Manufacturing plugin says Infor M3 uses two date formats: `YYYYMMDD`, as in `20261015`, and `YYYY-MM-DD`, as in `2026-10-15`. Both can turn up inside a single record, and shipments carry one of each. For that reason the plugin's skills are instructed to read both formats when they handle M3 output. Times have their own convention in M3: a value like `1600` means 16:00.